**Q: I assumed tools like Harmonic Security only see Claude in the browser. I want usage by department, including mobile and coding. Possible?**

Harmonic Security isn't limited to the browser. It uses the Claude Compliance API to govern Claude use across every surface: Desktop, Web, Mobile, Claude Code, and Cowork. Every interaction is classified with Harmonic's proprietary detection models to surface sensitive-data exposure, prompt injection, and AI usage and adoption insights broken down by team, department, and location.

The Compliance API is the interface that security platforms use to access Claude activity. Conversation content and session content from Cowork and Claude Code are available through it for Claude Enterprise, where only the Primary Owner can enable it. The Harmonic Security setup guide covers the connection.